Gabriel's nightly research job dies at the ten-minute mark even though he set the client up to continue unfinished answers. He had also assumed that his token limit capped the entire answer.

Both surprises come from how limits work with `BetaAutoResumeMiddleware`, the beta middleware in the Anthropic Ruby SDK that finishes turns that stop early:

```ruby
client = Anthropic::Client.new(middleware: [Anthropic::BetaAutoResumeMiddleware.new(max_resumes: 3)])
```

`max_tokens` and `timeout` apply to each request, not to the whole turn, and a resumed turn is made of several requests. The middleware resumes a response that stops at `max_tokens`, the server timeout or `pause_turn`, but a request that reaches the SDK's `timeout` is not resumed. That `timeout` is 10 minutes by default, unless the request is a stream that has started. For long turns like his research job, Gabriel raises `timeout`.